Giving every team the data it needs while keeping appropriate controls was something Carvana would once have had to build and maintain itself, according to Alex Devkar, the company's SVP of Engineering and Analytics. Carvana's current arrangement uses a single connection to its cloud data warehouse, with a separate identity limiting each team to its own slice. That setup allowed company-wide deployment, and it depends on the ability of Claude Tag to run under its own scoped identities.